**Worked Example: Debugging a Web Video SDK Build in Four Stages**

Suppose a developer is testing a browser app built on the Zoom Video SDK and consults the troubleshooting reference in the video-sdk skill of the Zoom plugin for Claude.

*Stage one: the join fails.* The app reports "Invalid signature". The reference suggests that the JWT (JSON Web Token) is malformed or expired and says to regenerate the signature server-side. The developer does so, and in this example the join succeeds.

*Stage two: a browser error appears.* The app now shows a SharedArrayBuffer error. The reference lists this among web-specific issues, with missing headers as the possible cause. The developer adds COOP/COEP headers, as it advises.

*Stage three: silence.* Inside the session, the developer can't hear the other participants. The possible cause given for this symptom is that audio has not been started, so the developer adds the call that the reference names:

```
startAudio()
```

*Stage four: asking for help.* Imagine that a problem remains after these fixes. The reference sets out four steps for getting support, in this order:

1. Collect SDK logs.
2. Note the SDK version and platform.
3. Document the steps to reproduce the problem.
4. Contact Zoom Developer Support at https://devsupport.zoom.us/.

Here the developer would record that the platform is the web and write down the sequence that triggers the fault before contacting support. The Zoom developer forum at https://devforum.zoom.us/ is also listed as a resource.